Before any research goes to an AI, two questions need an answer: how the collaboration will work, and which data the scientist is comfortable sharing. Settling them early produces personal rules for sharing, along with a grasp of several ways to collaborate. In the AI Fluency for Scientists beta course on Claude Academy, the lessons that teach this planning are grouped under the title "Lay the groundwork."